**Q: Half of our call notes live in Salesforce, not in transcript files. Can Cowork get at those, and where would I even turn that on?**

It can, through a connector, which lets Claude Cowork work directly with one of your systems. In Cowork, go to Customize → Connectors to set up connectors such as Salesforce and Google Drive. With Salesforce connected, Cowork can read the call notes logged to an opportunity. That helps when you are extracting themes from customer calls, because the themes then tie back to accounts. You control the permissions and access for these tools.